A computer that is off or asleep, or that has the Claude desktop app closed, leaves Claude without access to the folders stored on it. This matters for Claude Cowork's scheduled tasks, which run at set times such as every Monday morning. When such a task relies on a folder on your computer, leave the machine powered on and awake and the desktop app open.